# Procedure: measuring a token-trimming change on a cached Claude agent

Prompt caching lets the Claude API read a repeated request prefix cheaply instead of processing it at full price. Token-trimming features can add to that saving or undercut it, because they interact with the cache and with each other. This procedure separates the two outcomes.

1. **Record a baseline with caching on.** Capture cost and accuracy for a typical run and for a long one.

2. **Try input trimming.** There is evidence that it stacks with caching. On an earlier Claude model, Anthropic ran an issue-triage agent over 20 real bug reports with screenshots from a public repository, then over a longer variant with 2.6 times the tokens. Caching was enabled, and image resizing plus tool search lowered the cost of both runs further.

3. **Check the cache after each change.** Cache diagnostics confirms whether the cached prefix survived.

4. **Test context editing with care.** This feature clears stale tool results from the conversation, and each clear triggers a cache write. Configure it to clear in a few large batches instead of many small ones. In the triage measurement, where the model lacked preserved thinking, context editing added 73% to the 20-issue run and left the long run's cost unchanged.

5. **Decide on net effect.** Compare the whole run's cost with the baseline. A smaller context alone proves nothing about the bill, as the context editing result shows.

6. **Compare accuracy.** Removing tokens that never shape the answer rarely lowers output quality, so a drop is a reason to inspect what was removed.

Keep the changes that lower total cost and revert the others.